After a well-received demo, Kwame's manager asks him to turn the browser prototype, which uploads small audio pieces one after another, into a production feature that transcribes whole meetings continuously as they happen.

The Scribe skill in the partner-built Zoom plugin warns against that step. Pseudo-streaming over Zoom Scribe file uploads is not the preferred production design for live audio capture. The skill says to use it only when a lightweight browser demo or rough incremental transcript is acceptable. It says to avoid it when stable low-latency live transcription, lower overhead, or stronger continuity across utterances is needed.

For true live media streams, low-latency server ingest, or continuous in-meeting audio, the skill says to use `rtms`. Kwame's new requirement is continuous in-meeting audio, so under the skill's guidance he should build the production feature on `rtms`.